Devraj, a consultant, looks after Kotlin projects for several clients. Some are built with Gradle and run only on the JVM, the Java Virtual Machine. Others use a different build tool or have further targets. He asked which of them would be the best fit for Kotlin language support in Claude Code.

One sentence in the marketplace listing for the Kotlin LSP plugin settles it: "The plugin is optimized for JVM-only Kotlin Gradle projects." A project fits that description when it is written in Kotlin, built with Gradle, and targets the JVM alone.

Devraj sorted his client list by those three conditions. The Gradle projects with the JVM as their sole target match what the plugin is optimized for, so he began with those. His remaining projects fall outside that stated optimization.